**Decision guide: which Claude model should run your prompt?**

Work through these questions in order, using an eval: a set of cases, each pairing an input with the answer a person expects.

**What does one wrong answer cost you?** That cost sets your accuracy floor, the share of cases a model must get right before you would ship it. Settle it before looking at prices.

**Which models clear the floor?** Give every model the same cases and the same prompt, and drop any that scores below the floor.

**Which remaining model is cheapest per completed task?** Divide the total cost of each model's calls by the number of tasks it completed, and take the lowest result among the candidates.

Claude Academy's August 2026 demo shows why the order matters. The fictional consultancy Meridian had a 90% floor. Claude Haiku 4.5 came in at $0.0009 per completed task, cheaper than the others, but missed the floor and was excluded. Claude Sonnet 5 and Claude Opus 5 each got all 50 cases right, so price decided between them: $0.0020 beat $0.0046, and Meridian took Claude Sonnet 5. Newer models will give different results.

**Do your users wait for the answers?** An eval of accuracy and cost leaves latency unmeasured. If people are waiting, time each model's responses on your own cases in the same way that you scored them.

**Has the prompt or the case set changed since you decided?** The result holds only for the prompt and cases that produced it. After a change to either, a different model may be right, so run the eval again.